**Choosing which media a Zoom RTMS app receives**

Requesting everything from a Zoom RTMS stream takes the value 32; audio together with transcript takes 9; audio together with screen share takes 5. The individual flags are 1 for AUDIO, 2 for VIDEO and 4 for DESKSHARE, which is the name for screen share. All of these numbers go in the handshake's bitmask field, `media_type`, written for example as `media_type: 9`, and they are documented in the RTMS skill of the partner-built Zoom Plugin for Claude.